While tidying a server that links Claude to internal tools, a DevOps engineer finds a token and private key files sitting in a folder that every user on the machine can read. He wonders whether it matters, since the traffic is encrypted anyway.

For MCP Tunnels, the private beta feature that connects Claude to private MCP (Model Context Protocol) servers, it matters a great deal. An attacker who obtains the tunnel token together with either one of the customer's TLS private keys could impersonate the customer's MCP Gateway, the component that terminates the inner TLS layer. That attacker could then read MCP request payloads, including OAuth tokens. The engineer should protect these credentials according to his organization's security requirements, covering file permissions, encryption at rest and secrets management.